"Not found should be free," assumes a developer at a restaurant franchise group. Her status board asks Anthropic's Compliance API for each franchise organization's security standing every minute, including several that always answer 404, and it keeps hitting 429s.

On the Security posture endpoint, those 404s are charged twice: once to the shared limit (600 requests per minute per parent organization) and once to the endpoint's own lower limit. That holds in three cases:

- Security posture isn't available to the requested organization.
- The Security posture page has been turned off for that organization.
- The endpoint doesn't serve that organization.

Because the endpoint's limit is the lower of the two, repeated misses leave less room for organizations that do return data. Dropping those organizations from the frequent loop, or checking them less often, frees requests in both budgets.